The legal-clinic plugin from Anthropic lists four California statutes of limitations in its plausibility bands, each a rough range and not a computation. Personal injury is about 2 years from injury (CCP § 335.1), with discovery rule complications. Written contract is about 4 years from breach (CCP § 337). Oral contract is about 2 years from breach (CCP § 339). Fraud is about 3 years from discovery (CCP § 338(d)).